**Seeing the assumption behind each step of a program's logic**

A nonprofit program officer who wants to know what each step of a program depends on can get the answer as an interactive picture in chat. After the program is described, boxes for inputs, outcomes and impact appear in the conversation, joined by arrows. Clicking any of those arrows reveals what has to be true for that step to hold. This is Claude drawing a theory of change inline, with no arrow left unclickable.